**Q: After creating `agent-identity/signing-key.pem` as my own user, should I change who owns it before the Compose stack for self-hosted Claude Managed Agents uses it?**

On a Docker Compose deployment, yes, with two exceptions. Go to the directory that contains `agent-identity`, the folder with the key your server uses to sign agent identity tokens, and run:

```bash
sudo chown -R root:root agent-identity
```

This gives root ownership of the folder and everything in it. If your archive has a `compose` directory and you moved the folder into it with `mv agent-identity compose/agent-identity`, then `compose` is the place to run the command. Skip the step if you use Docker Desktop on macOS or rootless Docker.